# Four Misconceptions About Prompt Caching in the Claude API

Prompt caching in the Claude API reuses a prefix of the prompt, up to a breakpoint marked with `cache_control`. Several common beliefs about it are wrong.

**"Markers are what make caching work."** The order of the content counts for more. A prompt arranged correctly gets most of its caching for free. A prompt arranged badly cannot be rescued by any number of `cache_control` markers.

**"A short timestamp at the top of the system prompt is harmless."** Its size is irrelevant. Once a timestamp is interpolated into the system prompt's header, all content behind it becomes uncacheable, wherever the markers sit. Values that differ on every request, including timestamps, UUIDs and random IDs, should be dropped or relocated to the very end of the prompt.

**"If the meaning is the same, the cache matches."** Matching is on bytes. The same JSON object with its keys in another order is a different prefix. So is a prompt with an updated timestamp, or a `tools` list in which one tool is different. Each of these invalidates the cache from the changed position onward.

**"A conversation can't be cached because it keeps changing."** A chat grows by appending turns, which leaves the earlier content in place. Mark the last content block of the most recently added turn:

```
messages[-1].content[-1].cache_control = {"type": "ephemeral"}
```

Each following request then reuses the entire prior conversation. Breakpoints set on earlier turns stay valid as read points, so hits accumulate as the dialogue gets longer.